Step one of the Zoom plugin's Meeting SDK triage intake is headed "Which SDK + Which Platform?". It asks the developer to name the platform from a list of eight: `web`, `android`, `ios`, `react-native`, `electron`, `windows`, `macos` or `linux`. The same step requests the exact SDK package and version, and the Zoom client version if it is relevant. The intake is a reference file in the partner-built Zoom plugin for Claude.